A game studio keeps its level editor on GitHub and wants agents to clone it and push fixes. The operator has just stood up a self-hosted Claude Managed Agents server and needs to let it work with GitHub.

Sessions on a self-hosted server can use only the Git hosts that the operator allows. In the server's settings file, hosts go under `git.allowed_hostnames`, and the branches that agents can push to go under `git.allowed_push_refs`:

```yaml
git:
  allowed_hostnames:
    - github.com
  allowed_push_refs:
    - refs/heads/agent/
```

After editing the file, the operator applies the change. This configuration lets agents clone from `github.com` and push to branches under `agent/`. If the studio later uses another Git host, that host must be allowed in the same way.